An architect overseeing a COBOL rewrite has several modules built and needs to see at a glance which ones were shown to behave like the old code, and why any fell short.

After `/code-modernization:modernize-verify` has run, the early-access live progress pane of Claude Code's code-modernization plugin gives each built module one chip in the module list and one mark on its map tile. The verdict is `PROVEN`, `PARTLY PROVEN` or `NOT PROVEN`, as recorded in `analysis/<system>/VERIFICATION.json`. A module marked `NOT PROVEN` or `PARTLY PROVEN` also states its first reason in one line, which gives the architect a starting point. Had the project been an uplift, a same-stack upgrade, there would be a single verdict for the whole upgrade instead of one per module.